**`user-added` and `user-removed` in the Zoom Video SDK for Web**

`user-added` and `user-removed` are the client events for participants joining and leaving a Zoom Video SDK for Web session. In the pattern given by the Zoom plugin's video-sdk/web skill (Anthropic's knowledge-work-plugins repository), the `user-added` handler calls `client.getAllUser()` and renders video for users with `bVideoOn === true`. The `user-removed` handler cleans up the departed participant's video element with `stream.detachVideo(payload[0].userId)`.

```javascript
client.on('user-added', (payload) => {
  const users = client.getAllUser();
  // Render videos for users with bVideoOn === true
});

client.on('user-removed', (payload) => {
  stream.detachVideo(payload[0].userId);
});
```